Twelve areas are named as having helpers when the partner-built Zoom plugin for Claude describes building with the Zoom Video SDK in React Native. Audio, video and share are on the list, along with chat, recording and transcription. So are session, subsession and user, plus phone, CRC and annotation. According to the plugin's React Native architecture guide, which lives in Anthropic's knowledge-work-plugins repository on GitHub, these are among the wrapper's helper modules, which an app obtains through `useZoom()` or the handler.